**Two teammates, different alerts**

Marcus and Lena sit together at a game studio and run Claude Code on the same project. A pop-up appears on Marcus's desktop when Claude finishes while he is away. Lena never gets one and suspects a broken install. Marcus works in Kitty, and Lena works in WezTerm.

Her install is fine, because Claude Code's default notification depends on the terminal. Ghostty, Kitty, and iTerm2 get a desktop notification when Claude Code detects them, and iTerm2 shows it only after its alert settings are turned on. Apple Terminal has its own bell-related behavior. In every other terminal, WezTerm included, Claude Code sends nothing by default.

Lena has three ways forward. She can move to one of the three terminals that receive desktop notifications, set `preferredNotifChannel` to `"terminal_bell"` in `~/.claude/settings.json` to get a bell character, or configure a Notification hook that plays a sound or runs a command.